When a podcast network cancels a show, its admin script removes the show's workspace from Claude Enterprise. The producer had set up a recurring job in Cowork to draft weekly episode notes, and the developer is searching for the API call that removes it.

There is no such call in the Compliance API. The workspace is a classic project, the kind that bundles chats and has `is_coordinated` set to `false`. Delete project does not delete the Cowork scheduled tasks in a classic project, and no other Compliance API endpoint deletes them either. The user who owns a task can delete it in claude.ai.

The script can still call Delete project with a Compliance Access Key holding `delete:compliance_user_data`, once no chats remain attached. The scheduled task becomes a manual item on the offboarding checklist: the producer who owns it opens claude.ai and deletes it there.